**I've just joined an in-house team that uses the employment-legal plugin from Anthropic. A colleague said the leave check is a once-a-week habit, but that I can also run it any time I'm worried about a deadline. Did I understand that correctly?**

You did. The `leave-tracker` skill in the Employment Counsel plugin (`employment-legal`, from the anthropics/claude-for-legal repository) is meant to be used weekly. It is also meant for any moment when the attorney needs to know which leaves have deadlines coming up. The skill's description names three kinds: designation, certification and exhaustion deadlines. Either way you invoke it as `/employment-legal:leave-tracker`, and it surfaces only the open leaves that require an action, with an explanation of why.